**What must a request include to get a summary when I ask for one?**

*First week with the Claude API. I want to trigger summarizing myself, and I gather some flag is involved. Is it the same flag for every approach?*

The feature you want is compaction on demand, which is in beta. Its request needs two things: the beta header `compact-2026-09-04` and the `compaction` parameter, placed at the top level of the request.

That header belongs to the on-demand kind only. Compaction at a token threshold, where the API summarizes once input tokens reach your trigger, has a separate beta header of its own. A summarizer that you build yourself needs neither a header nor a parameter, since it runs entirely in your code. Check platform support for on-demand compaction before you depend on it.